**Organization instructions** in Claude for Government, the instructions Claude follows for everyone in an organization, can be set at both the tenant level and the organization level. Instructions set at the organization level replace the tenant's instructions for that organization and do not add to them. A change takes effect from each member's next message.